# Troubleshooting: a SessionStart hook doesn't install dependencies in a Claude Code cloud session

**Symptom.** Your repository's `.claude/settings.json` defines a SessionStart hook, a command Claude Code runs when a session starts or resumes. It works on your laptop, but in a cloud session the packages are missing. Check these four causes.

**1. The session has more than one repository.** In an Anthropic-hosted environment, a session with several repositories loads no hooks from any of their `.claude/settings.json` files, so your hook never ran. Move the install into the environment's setup script, which runs before Claude Code launches. Self-hosted environments have their own rules for which repository's settings apply.

**2. The work is running as a cloud thread in a project.** A project's cloud threads don't run hooks from a repository's `.claude/settings.json`. The fix depends on the hosting:

- Anthropic-hosted environment: install the dependencies with a setup script.
- Self-hosted environment: define a hook in the runner host's settings.

**3. The environment's network access is None.** Here the hook does run, but its install commands can't reach package registries and fail. Dependency installs need an access level that can reach those registries.

**4. The package manager doesn't work with the security proxy.** In Anthropic-hosted environments, outbound traffic from the session's VM goes through a security proxy. Some package managers don't work correctly with it, and Bun is one example.

To narrow it down, work out whether the hook ran at all. Causes 1 and 2 mean Claude Code never loaded the repository's hook, so editing the install script changes nothing. Causes 3 and 4 mean the install commands ran and hit a network problem. Asking Claude to run the install command in the session and report the error helps identify those.